# Reference Note: What `max_tokens: 0` Does on the Claude API

Setting `max_tokens` to zero turns a request into a prompt cache pre-warm. Sent at startup or on an interval, it removes the cache-miss latency from the first real request.

**Processing.** The API runs prefill over the prompt, writes the cache at the `cache_control` breakpoint and returns immediately.

**Request in the Python SDK, for Claude Opus 5.6:**

```python
client.messages.create(
    model="claude-opus-5-6",
    max_tokens=0,
    # Example values: copy these two settings from real traffic
    thinking={"type": "adaptive"},
    output_config={"effort": "high"},
    system=[{
        "type": "text",
        "text": SYSTEM_PROMPT,
        "cache_control": {"type": "ephemeral"},
    }],
    messages=[{"role": "user", "content": "warmup"}],
)
```

Thinking and effort are rendered into the prompt, so a pre-warm with other values can write an entry that real traffic never hits.

**Response and billing:**

| Item | Value |
|---|---|
| `content` | `[]` |
| `stop_reason` | `"max_tokens"` |
| `usage` | Populated |
| Output tokens billed | Zero |
| `cache_creation_input_tokens` | Normal cache-write charge |

The empty `content` is the expected result, and the request is not free.

**Rejected combinations.** The API returns `invalid_request_error` when `max_tokens: 0` is combined with `stream: true`, `thinking.type: "enabled"`, `output_config.format`, or a `tool_choice` of `{"type":"tool"}` or `{"type":"any"}`, or when it appears inside a Message Batches request.

**Repeating the call.** An interval re-warm helps only if traffic pauses for longer than the TTL, the entry's time to live. When real requests come more often than every 5 minutes, they keep the cache warm and no timer should be added. For bursts separated by long idle gaps, schedule the re-warm just under the TTL, or use `ttl: "1h"` so that fewer re-warms are needed.